**The chain of trust behind an `sk-ant-oat01-...` token**

Every access token issued by Workload Identity Federation (WIF) for the Claude API rests on three links, and the first of them lies outside Anthropic.

The first link is the identity provider (IdP), which signs a JSON Web Token (JWT) for a running workload. Most platforms deliver this JWT without extra work: GitHub Actions through its OIDC endpoint, Azure through the Instance Metadata Service (IMDS), Google Cloud through the metadata server, and Kubernetes as a projected service-account token. Inside the JWT, `iss` says which provider issued it, while `sub` and the other claims say which particular workload holds it.

The second link is verification. The JWT is posted to `POST /v1/oauth/token` under the `jwt-bearer` grant of RFC 7523, and Anthropic applies two checks. The token must verify against the issuer's JWKS, its set of public keys. It must also satisfy the match conditions of the federation rule, the Claude Console resource that binds an issuer to a service account. Passing only one check yields no token.

The third link is the result: a short-lived token of the form `sk-ant-oat01-...` that acts on behalf of the rule's target service account, a named non-human identity in the Anthropic organization.

A short lifetime limits the damage of a leak, but it does not strengthen the first link. Federated authentication is only as strong as the upstream IdP that signs the JWT, so WIF alone is not a complete security solution. Defense in depth comes from pairing it with controls the IdP already supports: workload identity binding, conditional access and audit logging.